An on-call developer for a newsroom fact-sheet agent finds `something already exists at the memory store's path` in a worker log and is about to delete the folder.

Check first. On self-hosted workers for Claude Managed Agents (beta), a memory store, the agent's saved files, is mounted as a directory, and this message has two causes. Another session on the same filesystem may be using that path. Alternatively, a previous session's worker was killed before its teardown ran, leaving the directory behind.

Find out whether a worker still runs a session that uses the path. If one does, do not remove the directory, because that worker removes it when it finishes with the session. If none does, remove the directory that the log line names. Any edits in it that had not synced are lost.